**Conclusion status in the cookbook-audit skill**

The cookbook-audit skill, defined in `.claude/skills/cookbook-audit/SKILL.md` in Anthropic's claude-cookbooks GitHub repository, audits a Cookbook notebook against a rubric. Its structural requirements number four parts of a notebook and give each a label. Introduction, Prerequisites & Setup, and Main Content, parts 1 through 3, are each labeled "Required". Part 4, the Conclusion, is the only one of the four labeled "Recommended".